**Q: Before I let a computer use agent sign in to our vendor portal, what should I know?**

Start with the risk. Running Claude's computer use tool inside applications that require login increases the chance of bad outcomes caused by prompt injection. Read Anthropic's "Mitigate jailbreaks and prompt injections" guidance before you give the model any login credentials.

If you decide the login is needed, supply the username and password in your prompt, enclosed in XML tags such as `<robot_credentials>`:

```xml
<robot_credentials>
username: portal-bot
password: example-password
</robot_credentials>
```

The tags are how you pass the credentials. The prompt injection risk of working in a logged-in application still applies.